**Q: People keep saying "workflow" when talking about Claude apps. Definition?**

A workflow is a series of calls to Claude that solves a specific problem by following steps decided in advance. The key word is predetermined: the developer works out the sequence beforehand and writes it in code.

For instance, an app that converts a photo of a metal part into a 3D model could call Claude to describe the part, call it again to model the part, render the result, and then call Claude to grade that rendering. Compare that with an agent, where Claude receives a goal plus tools and figures out the path itself.